Keeping stale results out of an earnings update is handled by three checks: a search for "[Company] latest earnings results [current year]", confirmation that the release is no more than 3 months old, and a match between the transcript's date and the release's date. Should the data prove outdated, Claude's instructions are to tell the user and look for the newest figures. These checks form Step 2, "Verify Timeliness", marked critical, in the equity-research earnings command of Anthropic's anthropics/financial-services repository.